# Reading the outcome of a dynamic workflow run

A dynamic workflow in Claude Code is a JavaScript script, written by Claude, that spawns subagents and connects their results in code. A Claude Cookbook example published July 22, 2026 ran one from the Python Agent SDK to check 10 claims in an investor update against four source files.

Claude wrote a 79-line script for that job. The last progress line in the log showed 50 agent tool calls and 198,723 tokens, and the run completed in 1.3 minutes at a cost of $0.60. It reported four claims contradicted, two unverifiable and four confirmed, and the skeptic agents upheld all four confirmations.

Among the contradicted claims in the example's answer key is a press quote. The draft said "the fastest-growing", but the article read "one of the fastest-growing online cycling retailers". A lone agent in a hurry often glosses over such a gap. A verifier devoted to one claim, followed by a skeptic, is much harder to slip past, and the advantage lies in that arrangement rather than in a more capable model.

Another run may differ on the supported claims. An article saying the company "recently expanded" into three categories does not confirm that the launches fell within Q2, and a skeptic may flag the claim for that reason. Such strictness is acceptable: a needless flag costs a minute of human review, while an unearned pass costs investor credibility.

Two features of the generated script are worth finding when you read it. The `schema` option on an agent call obliges verifiers to return structured verdicts instead of free text. Between phases, plain JavaScript decides which items move on, for example by forwarding only confirmed verdicts to skeptics, and that logic uses no tokens at all.